`batch.request_counts.processing`, `batch.request_counts.succeeded` and `batch.request_counts.errored` are among the tallies on a batch object from the Claude API's Message Batches API, as retrieved with the Anthropic Python SDK. They track progress and outcomes for the group of asynchronously processed requests. Here `message_batch` is the object returned when the batch was created.

```python
import anthropic

client = anthropic.Anthropic()

batch = client.messages.batches.retrieve(message_batch.id)
print(f"Processing: {batch.request_counts.processing}")
print(f"Succeeded: {batch.request_counts.succeeded}")
print(f"Errored: {batch.request_counts.errored}")
```